# Agent Skills as part of the system prompt

Agent Skills are folders of instructions, scripts and resources that extend Claude. A Messages API request names them in its `container` parameter and enables the code execution tool. Each listed Skill's name and description reach Claude through the system prompt, and three practical rules follow from that placement.

**The list is part of the cacheable prefix.** Prompt caching depends on requests sharing the same prefix. Skills are rendered into the system prompt in a fixed order, so two requests with an identical list produce an identical prefix. An application that uses prompt caching does best when neither the members of the list nor their order vary from request to request.

**The list should be short.** A Skill that the task never needs still affects performance. Several Skills belong together when the work crosses document types or domains: analyzing data in Excel and presenting it in PowerPoint, generating a Word report and exporting it to PDF, or pairing custom domain logic with document generation.

**The version decides which content runs.** An entry whose `version` is `"latest"` resolves to the newest version, and so does an entry with no `version` at all. During development this picks up each upload automatically. In production it means that a version uploaded by anyone in the workspace changes what deployed agents run, immediately.

Pinning a custom Skill to a `skver_...` version ID addresses both behavior and caching. Later updates to the Skill leave deployed behavior alone. The prefix is also protected, because with `"latest"` a newly published version can invalidate the cached prefix when it changes the Skill's description.